A bare `{"type":"array"}` with no `items` schema is what the Claude PHP SDK emits in structured outputs for arrays of scalars like `string[]` or `int[]`, so their elements are unconstrained. Element schemas are added solely for arrays of nested classes that implement `StructuredOutputModel`. For such a class, here called `MyModel`, name it on the `array` property with either a docblock or the `itemClass` argument of the `#[Constrained]` attribute.

```php
/** @var MyModel[] */
public array $first;

#[Constrained(itemClass: MyModel::class)]
public array $second;
```